**The Extensions Track SEP for entering Beta**

An Extensions Track SEP is the proposal that brings a Model Context Protocol (MCP) extension into Beta under SEP-3392 (created 2026-09-25). An Extension Maintainer or the Working Group submits it, following SEP-2133 and the SEP guidelines, and it is reviewed like a Standards Track SEP. It has to identify the Working Group and the Extension Maintainers, and it has to have a reference implementation in an official SDK. Once the SEP is accepted, the extension moves to `specification/beta/<name>`.